`POST /api/chat` and `GET /api/stream` are the routes that connect the browser to a Claude Managed Agents session in Anthropic's road trip planner quickstart. The chat route calls `sessions.events.send(user.message)` to deliver what the user typed. The stream route, defined in `src/app/api/stream/route.ts`, is a thin SSE (server-sent events) proxy that the browser reads with one EventSource. It proxies this request:

```
GET /v1/sessions/{id}/events/stream
   ?event_deltas[]=agent.message
   &event_deltas[]=agent.thinking
```